**Q: Claude Code says "--agents file not found", but I never gave it a file. I passed JSON right on the command line! What's it looking for?**

`Error: --agents file not found: <path>` means that no file exists at the path Claude Code tried to read. It can appear even when you intended inline JSON, because an `--agents` value that doesn't begin with `{` and isn't valid JSON is read as a path. If your shell mangled the JSON before `claude` received it, the damaged text can end up treated as a filename.

Check the quoting around the JSON and run the command again. If you did mean a file, which `--agents` accepts with `--print` from v2.1.281, check the path instead.